The `matter-workspace` skill in Anthropic's litigation-legal plugin handles the disabled case without an error. If `Enabled` is `✗` under `## Matter workspaces` in the practice-level CLAUDE.md, the skill tells Claude to explain that workspaces are off, since that state is the expected one for in-house users with one client. Users who actually work across multiple clients are to be pointed to this command, where they select a private-practice setting:

```
/litigation-legal:cold-start-interview --redo
```